**Still check `stop_reason` after non-streaming fallback**

Code that makes non-streaming Claude calls with automatic retries can still receive `stop_reason: "refusal"`. It happens when the fallback list is used up, and what arrives is the final refusal exactly as it was returned. A missing credit token is not the cause, because non-streaming refusals are retried with a token and without one alike. This is the behavior of the Claude SDKs' client-side refusal fallback middleware, currently in beta.